**Accion Labs: what kind of partner, and what tier?**

Accion Labs holds the Select tier on the Claude Marketplace service partners page. The company describes itself as an "AI-led Innovation Engineering company" whose job is to help enterprises build, modernize and operate software and digital platforms. It says it brings together five areas for this work: AI, data, cloud, automation and digital engineering. According to Accion Labs, that combination delivers secure, scalable solutions that accelerate business transformation.